`ant beta:worker` commands ignore the `--profile` flag. They reach a self-hosted Claude Managed Agents server once `ANTHROPIC_BASE_URL` is set to that server's URL:

```bash
export ANTHROPIC_BASE_URL=https://cma.example.com
```

The remaining `ant` CLI commands behave differently. Passing `--profile cma-server` makes them use the profile that `cma-server-admin login` wrote. After `ant auth logout`, those commands no longer use the active profile.